# Code review: a setup script for a Claude Code cloud environment

A setup script is the Bash script that a cloud environment runs before Claude Code launches in a new cloud session. This one was submitted for review:

```bash
#!/bin/bash
apt update && apt install -y shellcheck
npm install -g "typescript@$TS_VERSION"
docker compose pull
```

**The ShellCheck line is correct.** ShellCheck isn't pre-installed, and `apt update && apt install -y shellcheck` beneath `#!/bin/bash` installs it.

**`TS_VERSION` won't have your value.** You defined it in the environment's variables, but the setup script runs before the session sets those. Assign it inside the script. If the value were an API key or token, the first thing to check would be whether a network secret, a credential stored for a given host, can supply it.

**The last line can sink the session.** If the pull fails, the script exits non-zero. The session then fails to start, or starts without what the script failed to install. The pull is non-critical here, so append `|| true`.

**The installs run one after another.** Total runtime has to stay under roughly five minutes, because a longer setup leaves the environment uncached. These two installs are independent, so run them in parallel with `&` and `wait`. A single download too large to fit should move to a SessionStart hook that launches it in the background.

Revised version:

```bash
#!/bin/bash
TS_VERSION=5
(apt update && apt install -y shellcheck) &
npm install -g "typescript@$TS_VERSION" &
wait
docker compose pull || true
```